For a payments-terminal maker, a bug found before shipping is worth far more than the model bill, so its developer asks which Claude setup finds the most defects and what the premium is.

On Anthropic's internal defect-search benchmark, Claude Fable 5.2 running alone bought higher scores at higher cost. Across effort levels from `low` to `high`, it scored 1.6 to 5.9 points above Claude Opus 5.5 alone at `high`, for 1.5 to 2.4 times the cost.

Compared with Claude Fable 5.1 alone, Fable 5.2 was both better and cheaper at each effort level:

| Effort | Score gain | Cost reduction |
| --- | --- | --- |
| `low` | 3.6 points | 32% |
| `medium` | 3.8 points | 37% |
| `high` | 6.1 points | 21% |

These numbers reflect list prices when measured, so the team should confirm them on its own code.